`enabled` is a setting of `anthropic_beta_claude_tag_slack_channel`, the Anthropic Terraform provider's resource for a Claude Tag Slack channel, and it says whether Claude is on. Clearing it, which Terraform does when `settings` leaves it out, can turn Claude on in a channel where it was off, or off in a channel where it was on. The provider's documentation therefore advises setting it to the wanted value:

```terraform
settings = {
  enabled = true
}
```